The container used by the Claude API's code execution tool is fully sandboxed and has no internet access. One consequence concerns dependencies: no additional packages can be installed at runtime. Code that Claude runs there has the pre-installed Python libraries, such as pandas, matplotlib and sympy, and cannot add others while the container is running.